`/model` and `/effort` set the model and the effort level in Claude Code, and both remember the last choice as the default for the next session. Lydia Hallie's August 2026 article advises settling both before starting work, because changing either one mid-conversation can bust the prompt cache (the stored state that makes resent history cheap) and increase token cost. She also suggests running each command once in a fresh session to see what is actually selected, so that the decision is deliberate.